Visiting family for a week, Kenji has only a borrowed device with none of his development tools on it. A bug report arrives for his side project, and he wants Claude Code to look at it without installing anything.

A Claude Code cloud session is the option for working from a device with no local setup. By default, shell commands and file edits run isolated in a virtual machine that Anthropic hosts, so he needs no Docker and has no environment to build.

Two requirements apply. Cloud sessions require a Claude subscription. To clone a GitHub repository, he also needs a connected GitHub account. Since his project lives on GitHub, Kenji connects that account so the session can clone the repository and work on the fix.